General App is the modular app type on Zoom Marketplace, and its developer picks one of two OAuth types. Admin OAuth uses admin scopes, written `*:admin`, and its authorization covers either the entire account or specific users. User OAuth uses user scopes, and each user authorizes only themselves, in a self-service arrangement. This description comes from the App Types reference in the partner-built Zoom plugin for Claude.